A misspelled colleague's name on a Claude Team or Enterprise plan

Marcus runs IT for a logistics firm. A dispatcher named Siobhan shows up in the company's Claude organization as "Siobahn," and she sent him a ticket asking him to correct it. He spent ten minutes clicking through admin screens looking for an edit button beside her entry.

He can stop looking, because on Claude Team and Enterprise plans nobody can change another user's name on that person's behalf. Each member edits their own name, so the fix has to come from Siobhan.

Marcus closes the ticket with short instructions for her: log in to her Claude account, open Settings > General, correct the text in the "Full name" field, and click "Save changes." The same reply works for any later request of this kind, such as a member who has taken a new surname.